**Q: My agent sends `thinking: {"type": "between_tools"}`. Does that carry over when the Claude SDK falls back after a refusal?**

A: Usually not. The client-side refusal fallback middleware (beta) doesn't adapt settings for the fallback model, with this single exception: `between_tools` is sent as `disabled` on the retry, unless the entry's own `thinking` applies. An entry's `thinking` doesn't apply to streaming requests in TypeScript, C#, Java or Ruby, where only `model` and `speed` are used. Dropping the field isn't a safe workaround, because a request without `thinking` gets the fallback model's default, and on Claude Opus 4.8 that default is no thinking. To keep thinking, put this on the request:

```json
{"thinking": {"type": "adaptive"}}
```